# Design note: prompt suggestions in Claude Code

Prompt suggestions are text that Claude Code offers in the prompt input of an interactive session. They come from two places.

**At session start.** A newly opened session shows a grayed-out example command to help you begin. Claude Code picks it from the project's git history, so it reflects files you have worked on recently.

**After a response.** Once Claude has replied, Claude Code can propose the next prompt from the conversation history. Typical cases are a follow-up step from a multi-part request or a natural continuation of the workflow.

**Interaction.** Accepting takes two steps. `Tab` or `Right arrow` places the suggestion in the prompt input, and `Enter` submits it. Typing dismisses the suggestion.

**Cost.** Each next-prompt suggestion comes from a short background request to the model the session is already using. That request counts toward your plan's usage limits or your API costs. It reuses the conversation's prompt cache, so it consists mostly of cache reads plus a few output tokens. Claude Code skips a suggestion when the prompt cache is cold, to avoid unnecessary cost, and also in plan mode or after a response that ended in an error.

**Availability.** Suggestions are off by default, with the **Prompt suggestions** toggle hidden in `/config`, in sessions that don't fetch feature flags, such as those on a third-party provider or through a Claude apps gateway. The same holds in a first session after an install or upgrade whose flags haven't arrived yet.

**Turning them off.** Use the **Prompt suggestions** toggle in `/config`, set `promptSuggestionEnabled` to `false` in your settings file, or set the environment variable, which takes precedence over the setting:

```bash
export CLAUDE_CODE_ENABLE_PROMPT_SUGGESTION=false
```